**Which file types can the claude-api skill's full eval viewer actually preview? We produce images, HTML, and the occasional PowerPoint.**

The full viewer, `build-report.mjs`, decides by the `kind` field of each attachment, the entry that points a result at an artifact file. Kinds `image` and `svg` are shown inline. An `html` attachment appears in a sandboxed, scrollable iframe, and a `pdf` opens through the browser's native viewer. Both `json` and `text` are displayed in a `<pre>` block. Anything else uses the kind `file`, which covers docx, pptx and the like, and appears as a download chip. So your images and HTML preview in the page, and the PowerPoint is a download. Each attachment has a Hide/Show toggle. The lite report renders none of these kinds.